`Anthropic-Worker-ID` is the header that gets a worker counted in `workers_polling`, the Claude Managed Agents (beta) queue statistic for workers that polled a self-hosted environment in the last 30 seconds. A worker you wrote must send it when polling for work, since workers without it are left out of the count. If `workers_polling` stays at 0 and the worker uses an environment key, also confirm that `ANTHROPIC_ENVIRONMENT_KEY` and `ANTHROPIC_ENVIRONMENT_ID` are set on the worker host.